Marcus has one hour to check a draft comparing a new state law with his company's practices. No legal research tool was connected when it was produced, so the citations come from training knowledge, and he can't verify them all before his meeting.

The reg-gap-analysis skill, part of the privacy-legal plugin in Anthropic's claude-for-legal repository, tells him where to begin. According to the skill, the highest-fabrication items in privacy gap analyses cited from training knowledge are new state-law effective dates, enforcement-begins dates and article/section pinpoints, the exact article or section numbers cited. Those should be spot-checked first.

The skill's example wording for the reviewer note's **Sources:** line carries this warning and begins `not connected — cites from training knowledge`. Marcus starts with the two dates at the top of the remediation plan, then moves to citations tagged `[model knowledge — verify]`.